A developer at a consulting firm has Claude write slide text and then pastes it into a presentation by hand. She wants the API call itself to produce the deck.

Agent Skills fit this job. They are packages of specialized expertise that extend Claude for tasks such as creating documents, and Anthropic provides a pre-built one for PowerPoint. In a Messages API request, Skills go in the `container` parameter, whose `skills` list specifies which Skills Claude can use. With the Python SDK:

```python
response = client.messages.create(
    model="claude-opus-5-6",
    max_tokens=16000,
    container={
        "skills": [{"type": "anthropic", "skill_id": "pptx", "version": "latest"}]
    },
    messages=[{"role": "user", "content": "Create a 5-slide deck on retail trends"}],
    tools=[{"type": "code_execution_20260521", "name": "code_execution"}],
)
```

The Skill is named under `container.skills`, while `tools` holds the code execution tool, which Skills require.